A language-practice chat bot runs entirely inside Python coroutines, and its developer wants Claude's Spanish replies to show up bit by bit. The streaming code copied from an earlier script uses a plain `with` and a plain `for`, which is the synchronous form. The Anthropic Python SDK has an asynchronous counterpart for the Claude API. It needs an async client, opens the stream with `async with`, and reads the incremental text with `async for`:

```python
async with async_client.messages.stream(
    model="claude-opus-5-6",
    max_tokens=64000,
    messages=[{"role": "user", "content": "Ask me about my weekend in Spanish"}]
) as stream:
    async for text in stream.text_stream:
        print(text, end="", flush=True)
```

The method name, the arguments (`model`, `max_tokens`, `messages`) and `text_stream` are the same as in the synchronous version.